**Q: Can Claude Code remove a task from its list outright? And is it true that one of its skills posts pull request links to Slack?**

Yes to both, as of Claude Code 2.1.20. That version added the ability to delete tasks via the `TaskUpdate` tool.

The Slack behavior belongs to the `/commit-push-pr` skill. In 2.1.20 it was changed to post PR URLs to Slack channels automatically, on the condition that this is configured via MCP tools. The same release widened access to one more command: `/copy` was changed to be available to all users.